**A quick check before starting a Claude Code cloud session**

"I'll need to see how this goes first" is a useful signal when choosing where to run a Claude Code task. The thought suggests that the right approach isn't settled and that the user expects to adjust direction based on what appears. Cloud sessions fit well-defined tasks that Claude completes independently on a GitHub repository, with a pull request to review at the end. For a task that prompts this hesitation, the option to consider instead is a local session in Claude Desktop, the terminal, or an IDE.